While reading request logs on her university's LiteLLM proxy, Ngozi spots new content in some calls from the desktop app: a beta value, plus rules, folder paths and a user name. She needs to know what produces it and whether to strip it.

It comes from Server-side Auto mode checks in Claude Desktop on third-party (3P), the boolean key `inferenceGatewayAutoModeServerChecks`, available since version 4.16336.0. While it is on, Auto requests and Claude tab Manual requests carry an `anthropic-beta` value and `safeguards`. The `safeguards` content holds those session details, sent so the provider can check risky actions.

Ngozi should leave them in place, because the gateway must forward both unchanged and also return `safeguard_results` and tool-use IDs unchanged. The key is deprecated in favor of **Allow Auto mode**, which can be turned off to keep session details from the provider in Code.